**One filtered search instead of a query per item**

For better performance, a Claude Code plugin command should not fetch items one at a time from an MCP (Model Context Protocol) server, as this discouraged loop does:

```markdown
Steps:
1. For each item ID:
   - Call mcp__plugin_api_server__get_item
   - Process item
```

The preferred approach calls `mcp__plugin_api_server__search` once, narrows it with filters such as `project_id`, `status` and `limit`, and then works through all the results. Anthropic's plugin-dev toolkit contrasts the two approaches under "Batching Requests" in the mcp-integration skill's tool-usage guide.